**Telling Claude to repeat a job every week**

To have something like a Monday readout recur, tell Claude what the job is and how frequently you want it. Claude may come back with a proposal, which you read over and accept by clicking Schedule. When no schedule is offered, there is a second path: go to Scheduled, choose New task, and pick Create with Claude. Either way you end up with a scheduled task, and its approval mode deserves a look, since new ones may act without asking.